**Is there a safe way to view eval cases in a browser when using `/claude-api build-eval`?**

Use the workflow's report builder. `/claude-api build-eval` guides you through building an eval for a Claude-powered application, and its report builder turns cases into `report.html` once they are already in the workflow's results row shape. It escapes, sanitizes and sandboxes case text, which matters because inputs drawn from transcripts, tickets and logs are untrusted and may contain a `<script>`. The report builder is the one HTML surface meant for this content, so don't substitute a hand-written page. If your cases aren't in the row shape yet, stay in markdown: a table of cases followed by one section per case with the input in a fenced block.